**Q: I'm thinking of removing an expensive skill. If its row shows a big amount, we save that amount by turning it off, don't we?**

Not that amount. In the Claude API's Get Skill Usage response (`GET /v1/organizations/analytics/skills`, Claude Enterprise plan, `read:analytics` scope), neither monetary field measures the skill's incremental cost, meaning the extra cost that the skill itself adds. `estimated_overage_spend` is the cost of the requests or messages that involved the skill, and `attributed_list_price` is the list-price value of the requests that involved it. The same request would still have cost something without the skill active. Read both fields as the size of the work in which the skill took part, not as a forecast of savings from removing it.